`next()` with a generator expression is the Python idiom that Anthropic's ticket routing example uses to read the text of a Claude API response. The generator walks through the content blocks in `message.content`, keeps those whose `type` is `"text"`, and `next()` returns the text of the first one:

```python
summary_and_intent = next(
    (block.text for block in message.content if block.type == "text"), ""
)
```

The second argument, an empty string, is the fallback returned when no block of type `text` is present.